The Zoom plugin's recording pipeline example, in Anthropic's knowledge-work-plugins GitHub repository, lists three common pitfalls in ingesting Zoom cloud recordings, and one of them is "Not handling redirect responses from `download_url`." The `download_url` is the address used to download a recording file. A redirect response points the client to a different location, so download code written for this pipeline has to handle that kind of response when it requests the file.